A developer at a small tutoring startup likes to try new Claude capabilities as soon as Anthropic releases them, including the ones still in beta. His company buys its cloud services through Google Cloud, and he wonders whether going that route means waiting for each feature to arrive.

With Claude Models on Google Cloud (Anthropic managed), there is no such wait. The offering, which Anthropic announced as generally available on October 22, 2026, gives Google Cloud customers the full set of Claude API features. New features and betas ship on it the same day they go live on the native Claude Platform, which is Anthropic's own platform. A beta released there on a given day therefore reaches this developer's Google Cloud setup on that day. Anthropic's documentation has the full list of features available on Claude Models on Google Cloud.